**Additional per-parent-organization limits in the Compliance API**

429 Too Many Requests from the Claude Compliance API does not always point to the shared limit of 600 requests per minute. Four further limits apply for each parent organization:

* The remote session endpoints, which serve sessions that run in the cloud, carry a second request budget.
* The remote session list has a lower limit for requests with `order_by=updated_at`.
* The Security posture endpoint has a lower limit of its own.
* A separate delete budget exists, which a project or file delete in the new projects experience can exhaust.